# Voice calls in Claude Duet for Mac

A voice call in Claude Duet for Mac begins when the user chooses "Talk with Claude" or presses Control-Command-T. macOS asks before the app uses the microphone, as it does for notifications, the camera, photos, location, calendars, and reminders. These choices are changed in System Settings > Privacy & Security and System Settings > Notifications.

The call keeps listening while the user works in other apps, for up to an hour, and after the window is minimized or closed or the app is hidden. It ends sooner if nobody speaks, and locking the Mac or putting it to sleep ends it. What is said can be saved in the chat, including the words of people nearby, so they should be told before the call starts.

Claude may act on a request that it hears without waiting for a click on "Send." On Enterprise plans and in some organizations, requests heard while the user is in other apps wait for "Send."

A separate setting, "Show your status in the menu bar" in Settings > General, displays a short status like "In a call" only in the user's own menu bar. It is off by default and needs "Show Claude Duet in the menu bar" turned on first. To produce the status, the app checks when the user last typed, clicked, or scrolled; which app is in front; other apps' microphone use and calls; screen mirroring, screen lock, sleep, the screen saver, and user switching; and connected displays, power, and time zone.